A Claude Platform workspace that stays on Anthropic-managed storage isn't on Enterprise Frontier Safeguards (EFS), the beta Zero Data Retention offering that requires the organization's own bucket. The organization can still supply its own encryption key for that storage, or switch off Anthropic Human Review there. These two choices are provided by Enterprise Data Controls, which an organization receives together with EFS when it accepts the EFS and Enterprise Data Controls terms.